**Design Note: One Multilingual Team on Claude Models on Google Cloud (Google managed)**

A team with a Python prototype plans services in Go, Java, PHP, Ruby and Rust, all calling Claude Models on Google Cloud (Google managed) on Agent Platform through Anthropic SDKs.

The prototype calls Claude Opus 5.6 on the global endpoint, authenticated by Application Default Credentials. That model requires the project to have data sharing on or zero data retention approved for it, or requests return 403.

```python
from anthropic import AnthropicVertex

client = AnthropicVertex(project_id="MY_PROJECT_ID", region="global")
message = client.messages.create(
    model="claude-opus-5-6",
    max_tokens=1024,
    messages=[{"role": "user", "content": "Hey Claude!"}],
)
```

Each port uses its own language's entry point in place of `AnthropicVertex`.

The Go service relies on `vertex.WithGoogleAuth()`:

```bash
go get github.com/anthropics/anthropic-sdk-go/v2
go get github.com/anthropics/anthropic-sdk-go/v2/vertex
```

Java works through `VertexBackend`. These are the Gradle lines, and Maven can declare the same two artifacts:

```kotlin
implementation("com.anthropic:anthropic-java:3.27.0")
implementation("com.anthropic:anthropic-java-vertex:3.27.0")
```

For PHP, the class is `Anthropic\Vertex\Client`:

```bash
composer require anthropic-ai/sdk google/auth
```

Ruby's client is named `Anthropic::VertexClient`:

```bash
bundle add anthropic
bundle add googleauth
```

In Rust, `vertex::Client` fills the role:

```bash
cargo add anthropic --features vertex
cargo add tokio --features macros,rt-multi-thread
```

Should the team add a TypeScript service, it would use `AnthropicVertex` under the same name as Python, and a C# service would use `AnthropicVertexClient`. Whatever the language, the identity making the calls must be granted an IAM role with `aiplatform.endpoints.predict`, for example Agent Platform User (`roles/aiplatform.user`).